A graphic designer browsing Anthropic's anthropics/skills repository on GitHub wants to know which typefaces come with attribution notices and what license covers them before she picks one for a poster.

The repository's `THIRD_PARTY_NOTICES.md` file lists 27 fonts, all under the SIL Open Font License v1.1: Arsenal SC, Big Shoulders, Boldonse, Bricolage Grotesque, Crimson Pro, DM Mono, Erica One, Geist Mono, Gloock, IBM Plex Mono, Instrument Sans, Italiana, JetBrains Mono, Jura, Libre Baskerville, Lora, National Park, Nothing You Could Do, Outfit, Pixelify Sans, Poiret One, Red Hat Mono, Silkscreen, Smooch Sans, Tektur, Work Sans and Young Serif.

Each entry carries its own copyright line. The license lets these fonts be used, studied, modified and redistributed freely as long as they are not sold by themselves. Its requirement that fonts stay under this license does not apply to documents created with them, which covers her poster.